The primary owner of a Claude Enterprise organization is the one member whom `POST /v1/organizations/users/{user_id}/sign_out`, the Admin API's beta sign-out request, can't sign out. Passing that person's ID produces a 400 with the error code `cannot_sign_out_primary_owner`. The Members page offers no way around this, because nobody in the organization can sign out the primary owner there either. Primary owners end their own sessions from their account settings in claude.ai.